**Q: Who started this chat? Usually I get an email address back, but for a few chats `user` is just null.**

The `user` object in the Get chat messages response of Anthropic's Compliance API (`GET /v1/compliance/apps/chats/{claude_chat_id}/messages`) identifies the person who created the chat. It has two string fields, `id` and `email_address`:

```json
"user": {
  "id": "user_xyz456",
  "email_address": "user@example.com"
}
```

It is null when two conditions hold together: the API key is restricted to one organization, and the chat's creator is no longer a member of that organization. If you call the endpoint with such a key, check `user` for null before reading `id` or `email_address`.